Background that Claude already holds, such as what a PDF file is, uses up tokens while adding nothing new. An author can catch such passages by testing every piece of information for whether Claude truly needs it, whether Claude can be presumed to have it, and whether the paragraph earns the tokens it consumes. Behind this habit is the starting premise for writing an Agent Skill, namely that Claude is already very smart and should be given only what it lacks.